# Prompts in MCP Servers

A server built on the Model Context Protocol (MCP) can offer its clients ready-made instructions called prompts. The server's authors write a prompt once, with care, and any client can use it in place of composing instructions from nothing. A prompt works like a well-made template.

Converting a file to markdown shows why this is useful. A user who types "convert report.pdf to markdown" will get a decent result, so the task is possible without any help from the server. The output will probably be much better, though, when it comes from a specialized formatting prompt that the server's authors have engineered and tested thoroughly. Prompts exist to close the gap between an improvised request and a refined one.

Mechanically, a prompt defines a set of user and assistant messages. The client asks the server for a prompt, the server answers with a list of messages, and that list can go straight to Claude.

In Python with FastMCP, a prompt is a decorated function, and its signature mirrors that exchange:

```python
@mcp.prompt(
    name="format",
    description="Rewrites the contents of a document in Markdown format",
)
def format_document(
    doc_id: str = Field(description="Id of the document to format"),
) -> list[base.Message]:
    # Return a list of messages
```

The `@mcp.prompt` decorator supplies the prompt's `name` and `description`. The return annotation, `list[base.Message]`, describes the list of messages that the client receives when it requests the `format` prompt.